An IT administrator at a consultancy is asked to give consultants an AI assistant inside Microsoft Word and to write the ground rules for using it on reports that go to clients. Claude for Word fits the request: it is an add-in generally available on Pro, Max, Team, and Enterprise plans, and organization admins can deploy it through the Microsoft 365 Admin Center.

Two of Anthropic's best practices for using Claude for Word safely and effectively belong in the administrator's rules. The first is to use appropriate permissions and access controls. The second is to maintain human oversight for client-facing work, so a consultant reads and approves each report that Claude helped to edit before it leaves the firm. Claude for Word is not recommended for final client deliverables without human review.